**When a chat expires, do its artifacts survive?**

*I'm pretty new to Claude Enterprise. My company has a retention period on chats, and I've made some artifacts in my conversations that I'd hate to lose. Do they stick around once the chat goes?*

They don't. When chats reach the end of their custom retention period on a Claude Enterprise plan, they are deleted, and any artifacts within those chats are deleted with them. This covers all chats, including chats within projects. Note that a custom retention period set for projects supersedes the one set for chats. The deletion is permanent and nothing can be recovered afterward, so keep track of when each conversation's last message was sent, since a chat's period counts from then.